# Briefing: How QuickDesign Auto-Subtitling Works and What It Costs

**Subject.** The quickdesign skill, part of the anthropics/claude-plugins-community repository on GitHub, directs Claude to caption UGC (user-generated-content style) ad videos with a separate command, `quickdesign video subtitle`, once generation has finished.

**Mechanism.** Behind the command is an endpoint named fal-ai/workflow-utilities/auto-subtitle. It transcribes the real soundtrack with ElevenLabs ASR (automatic speech recognition), which yields word-level timing, and uses libass to render the captions in the chosen style.

**Prohibited shortcut.** Claude is never to have Seedance burn captions by way of the prompt. Seedance is a video generation model, which the QuickDesign CLI lists as Seedance 2.0. The skill's stated reason is that such subtitles are hallucinated, showing wrong timing, paraphrased wording and incomplete sentences, while the dedicated endpoint works from the audio that was generated.

**Price.** According to the skill, fal.ai charges $0.03 per minute of source video. QuickDesign's standard rate to the user is 1 credit per second, which is 60 credits per minute. Every call carries a 20-credit minimum to cover infrastructure overhead.

| Source duration | Credits |
|---|---|
| 8s | 20 (minimum) |
| 15s | 20 (minimum) |
| 30s | 30 |
| 44s | 44 |
| 60s | 60 |
| 90s | 90 |

**Disclosure to the user.** The plan summary that Claude presents must keep the subtitle charge distinct from the generation charge and give their sum. In the skill's example, a three-segment video at 1500 credits plus subtitles on the final 36-second file at 36 credits is quoted as a total of 1536 credits.